On a new computer, don't expect your sign-ins, your connectors (the links that let Claude reach another service), or the folders you added to a project or task to show up after you bring over your Claude Desktop data. These are among the things that remain behind. The limit belongs to the zip export and import that Claude for Government offers for moving computers, an optional feature that depends on your organization allowing it.